Claude Opus 5.6 can be used with Zero Data Retention (ZDR) by an organization that qualifies; for everyone else, the model requires 30-day data retention. Eligibility for Enterprise Frontier Safeguards (EFS), Anthropic's beta ZDR offering based on a customer-owned bucket, lets an organization use EFS for this model. An organization that already has a Legacy ZDR arrangement might not need EFS, and it should check whether Claude Opus 5.6 is usable under Legacy ZDR.